The advisor tool is the only server tool that the Claude API token counting endpoint, `messages/count_tokens`, accepts; the others return an error. Its count has a limited scope. When a token counting request includes the advisor tool, the returned `input_tokens` value covers the executor's first sampling call only, and nothing beyond that call is part of the number.